The `actor` object is one of nine top-level fields in this Security posture activity from the `data` array of a Compliance API Activity Feed response. The other eight are `id`, `type`, `created_at`, `organization_id`, `organization_uuid`, `control`, `action` and `status`. Here `actor` identifies the person who attested to a security control.

```json
{
  "id": "activity_01Hq7ZtYc4Vb2NmKx8RsPd3W",
  "type": "org_security_control_attestation_updated",
  "created_at": "2026-10-20T15:04:00.220114Z",
  "organization_id": "org_01JuY4bkwkH1x4PodBJaWmh2",
  "organization_uuid": "91012d09-e48b-438e-a489-1bebfd8fa6f9",
  "actor": {
    "type": "user_actor",
    "email_address": "priya@example.com",
    "user_id": "user_01WxYzAbCdEfGhJkMnPqRsTu",
    "ip_address": "192.0.2.34",
    "user_agent": "Mozilla/5.0..."
  },
  "control": "directory_sync_enabled",
  "action": "attested",
  "status": "accepted_risk"
}
```